A service account in the Claude API is a named non-human identity within the caller's organization, for example one named `ci-deploy-bot`. It is a pure identity, made of a name plus an organization. Authorization lives on whatever references the account, namely federation rules. The API represents it as a `ServiceAccount` object, which is what the Update Service Account endpoint returns.